Priya, a freelance developer, has been hired by a logistics firm to connect its dispatch software to the company's Zoom chat. She wants one dependable list of every call she can make, instead of piecing paths together from scattered tutorials.

The partner-built Zoom plugin in the GitHub repository anthropics/knowledge-work-plugins has that list. The plugin is a Claude plugin for planning, building and debugging Zoom integrations, and its rest-api skill includes this file:

```
partner-built/zoom-plugin/skills/rest-api/references/team-chat.md
```

The file describes itself as the authoritative endpoint inventory for the Zoom Team Chat API. It mirrors the official Zoom API Hub OpenAPI document for that product area, meaning Zoom's published description of the API. Each endpoint appears in a table with its method, path, summary and operation ID, so Priya can look up the calls her project needs.